# `stop_hook_active` in the self-hosted Stop hook

`stop_hook_active` is a field in the Stop hook payload that Claude Code sets to `true` when it re-invokes the hook after a block. The reference script for self-hosted runners, `stop-hook-nudge.sh`, checks it first and exits, so Claude is nudged to commit and push only once per turn:

```sh
in=$(cat)
case "$in" in *'"stop_hook_active":true'*) exit 0 ;; esac
```

The match depends on the harness emitting compact JSON, with no space after the colon. Use jq if you need a check that tolerates whitespace. Self-hosted environments are in public beta on Team and Enterprise plans.